Does the script need one piece of Claude's text or all of it? Either way, the answer from the Messages API is held in an array of blocks named `content`, so the script must filter by block type before reading `.text`. For everything, run the first command below on the captured `$response`. For just the earliest text block, run the second, which adds `jq`'s `first`. The filtering step in both is `select(.type == "text")`.

```bash
echo "$response" | jq -r '.content[] | select(.type == "text") | .text'
echo "$response" | jq -r 'first(.content[] | select(.type == "text")).text'
```